An integration that configures apps for a Zoom Room controller needs one granular OAuth scope, `zoom_rooms:write:zoom_apps:admin`, and no unsuffixed or `:master` alternative is listed for it. The Zoom plugin, a partner-built Claude plugin in Anthropic's knowledge-work-plugins repository, ties this scope in its granular-scopes reference to the Zoom Rooms endpoint called Config Zoom Room Controller Apps.